# Side by side: cloud and self-hosted environments for a scheduled deployment

Where a recurring agent runs determines what can be attached to it. In Claude Managed Agents (beta), a scheduled deployment packages everything a session needs, meaning an agent, an environment and optional files, GitHub repositories, memory stores and vaults. It adds a `schedule` that sets the fire times and `initial_events` that begin each run. The required `environment_id` selects the environment, in the shape that `sessions.create` uses, and that choice limits the optional resources.

| Resource type | Environment rule for a deployment |
|---|---|
| `file` | Needs a cloud environment |
| `github_repository` | Needs a cloud environment |
| `memory_store` | Can be attached on a self-hosted environment, with an SDK worker |

**Files and repositories.** A deployment aimed at a self-hosted environment cannot use `file` or `github_repository` resources. An agent that is meant to read an attached repository every night therefore has to target a cloud environment.

**Memory stores.** A self-hosted deployment can carry `memory_store` resources under two conditions. An SDK worker is required. The attachment also has to be made through the API or an SDK, because the Console's deployment form offers no memory stores for self-hosted environments. A developer who finds no such option in the form has met a limit of the Console and not of the platform.

**Applying the table.**

- An agent that updates dependencies in an attached GitHub repository weekly needs a cloud environment.
- An agent that summarizes an attached file each Monday also needs a cloud environment.
- An agent that only needs a memory store can stay self-hosted, provided an SDK worker is in place and the deployment is set up through the API or SDK.